Kwame, a QA engineer, wants container build logs saved for bug reports. Docker is exempt from Claude Code's isolation on his machine, but once Claude sends the output to a file, the build runs isolated.

His exemption lives in `sandbox.excludedCommands`:

```json
{
  "sandbox": {
    "excludedCommands": ["docker *"]
  }
}
```

Even with a matching entry, Claude Code can keep a Bash call sandboxed when it includes a redirection. `docker build . > build.log` is one example, and a `<<EOF` heredoc is another. A redirection that only duplicates a file descriptor doesn't count, so `2>&1` alone doesn't have this effect.

Wrapping the build in shell logic leads to the same outcome. A command substitution, a subshell, or a control-flow block such as `if` or `for` can also keep the call in the sandbox. These are among several shapes that Claude Code treats this way.